**The Microsoft Graph permissions screen for Claude for Outlook**

The Microsoft permissions screen shown during admin consent for Claude for Outlook lists four items: `Mail.ReadWrite`, `Calendars.Read`, `User.Read`, and `offline_access`. Once the administrator selects Accept, every user in the organization can use the add-in without additional Microsoft prompts. The grant is effective immediately. The wait of up to 72 hours applies only to the rollout of the add-in itself.